Oleksandr builds internal automation on Claude Code. His instructions have Claude pass a permission mode each time it delegates work to a helper agent, and after an update those helpers appear to ignore the value and behave like the main session.

That matches a deliberate change. Claude Code 2.1.212 (July 17, 2026) deprecated the `mode` parameter of the Task tool, the tool used to launch subagents, and the parameter became ignored. Subagents inherit the parent session's permission mode by default. On 2.1.212 or later, passing `mode` to the Task tool has no effect, so Oleksandr can remove it from his instructions. The setting that deserves his attention is the permission mode of the parent session, since that is what his subagents receive by default.